# Worked example: one marketplace policy, several outcomes in Claude Code and claude.ai

An organization sets `strictKnownMarketplaces`, the allowlist of plugin marketplace sources, in the claude.ai admin console. Its platform group has separate server-managed settings, and everybody else falls under the catch-all configuration. These cases follow.

**A member adds an unlisted git repository as a marketplace from the Desktop app's Customize page, outside the Code tab.** claude.ai refuses it. The same check runs on the **Plugins** page and on claude.ai, for personal and organization-wide additions, and it also refuses repositories named in a `blockedMarketplaces` blocklist.

**Someone adds a marketplace for the whole organization that only the platform group's allowlist permits.** It's refused, since claude.ai tests organization-wide additions against the allowlist in **Everyone else**.

**A member added a marketplace before the lists existed, and another uploads a plugin.** claude.ai checks neither. Claude Code still enforces the lists in sessions that read server-managed settings.

**An old `enabledPlugins` entry names a marketplace nobody registered.** The plugin doesn't load, and `/plugin` shows the policy error instead of a not-found error. This happens while any allowlist is set, and also while a blocklist names any source besides `skills-dir`.

**The lists move out of the console into a managed settings file or OS-level policy.** Claude Code enforces them wherever it reads that source. claude.ai doesn't read it, so those lists no longer apply to additions made on claude.ai.